Nine in the morning, but whose morning? Aiko leads a support team split between Tokyo and California, and the agent that summarizes tickets is set for 9am. She needs to know which clock that refers to.

The Anthropic Terraform provider, in public beta, shows it. Its `anthropic_beta_deployment` data source reads a deployment, the configured instance of an agent together with its optional schedule. Next to the cron expression sits `schedule.cron.timezone`, a read-only string holding an IANA timezone identifier, such as "America/Los_Angeles" or "UTC". If Aiko sees "America/Los_Angeles", the schedule is on the California team's time.

```terraform
data "anthropic_beta_deployment" "tickets" {
  deployment_id = var.deployment_id
}

output "schedule_timezone" {
  value = data.anthropic_beta_deployment.tickets.schedule.cron.timezone
}
```